An online school retired a scheduling service, and its platform team is writing a cleanup script. The script must remove the rule that let Claude reach the service from Slack and log which rule went away.

The Claude Tag API, in beta for Claude Enterprise organizations only, has a delete call for this. The rule is a domain entry, which belongs to a Claude Tag Bundle and allows or blocks requests to named hosts. In the Python SDK, send the entry's ID along with `bundle_id`:

```python
client = anthropic.Anthropic()

deleted = client.beta.organization.claude_tag.bundles.domains.delete(
    "apr_01Tk7mWb4XcQ9dF2yLs8Vn3e",
    bundle_id="capp_011CZkZjLP1cWxj5EtMmdgbq",
)

print(deleted.bundle_domain_id)
```

The response confirms the removal, and the ID to log is in `bundle_domain_id`:

```json
{
  "type": "bundle_domain_deleted",
  "bundle_domain_id": "apr_01Tk7mWb4XcQ9dF2yLs8Vn3e"
}
```

The script's Enterprise Admin API key needs `write:claude_tag`. Deleting an allow or block entry can widen Claude's access if the environment permits requests that the entry stopped.